**How an MCP client learns that events were skipped**

A client can resume an MCP event subscription from a stored cursor (an opaque stream position) and still miss events. Three situations cause this: the upstream system no longer retains history that far back, the client's `maxAgeMs` replay limit starts later than the cursor, or the server caps replay on its own. The Events extension for MCP, defined in SEP-3415 (Final, created 2026-10-05), reports all three identically and gives the client no way to tell them apart on the wire. Whenever delivery starts later than the supplied cursor, the single indicator is `truncated: true`.